**How do MCP file input descriptors relate to tool annotations? They sound like two separate systems for describing tools.**

They are meant to line up. The Model Context Protocol (MCP) File Uploads Working Group regards a file input descriptor, the declaration that a given input is a file, as a form of input-parameter metadata. Because of that, descriptors should stay consistent with the broader annotation taxonomy, and the group's charter names the Tool Annotations Interest Group (Tool Annotations IG) as a related group on this point. The descriptor is being worked out around SEP-2356, a proposal that had Draft status as of 2026-10-21.